When a Claude Enterprise organization needs to know which Claude Tag settings are in effect in a Slack channel, and the origin of each, it can ask the `/v1/organizations/claude_tag/` endpoints. The same endpoints attach Access bundles and read or update settings on a Slack channel or a Slack workspace. They make up the Claude Tag API, a beta released on October 23, 2026, that uses the header value `experimental-claude-tag-2026-10-21`.